A network engineer at a manufacturing firm has finished routing Claude Code through the company's proxy. His next ticket is to tighten the firewall, and he plans to let developer laptops reach only that proxy's address, on the theory that all Claude Code traffic now flows through it.

That plan blocks traffic Claude Code sends by another route. A gateway, the proxy between Claude Code and a model provider, routes model API requests. Claude Code itself sends version checks and downloads directly to Anthropic, separate from the gateway path. The network therefore still needs egress (outbound access) to the domains Claude Code requires, and his firewall rules should keep allowing them. If he wants less of this direct traffic, Claude Code offers ways to turn off traffic outside the gateway path, configured separately from the gateway.